An unknown certificate or token on a Claude Enterprise MCP tunnel is one that no cluster or host uses and no Owner recognizes. After a leak, the Owner looks for such items by comparing **Certificates** with the engineer's list of certificate authorities (CAs) and checking each token. The item is revoked, unless the exception for a CA with no recorded fingerprint rules that out. Revoked or not, the compromised MCP tunnel response comes next.